**Letting Cowork run alone while keeping a pause for unsafe-looking actions**

For a Claude Cowork task that should proceed by itself but still stop and ask when something looks unsafe, there is a mode between asking about each new tool or site and never pausing. It governs actions in your connectors too, and tool permissions let you choose what Claude can use in each connector. The mode is **Automatically approve**, and the picker displays it as **Auto**. Team and Enterprise members won't see it if their organization has it off.